**Version 0.45.0 for PHP developers using uploaded files**

Release 0.45.0 marks the point where the Anthropic PHP SDK's beta file calls quit attaching `files-api-2025-04-14`. A PHP application that only needs standard Files API operations can call `$client->files`, the stable namespace. One that needs a beta Files feature lists the feature's beta in `betas`, works with classes from `Anthropic\Beta`, and makes its calls through the beta namespace:

```php
$client->beta->files
```